Farida sells handmade soap and linked Zoho Books to Claude last week. She is surprised to be asked for files anyway when she starts closing the month.

The request is part of the month-end-prep skill in Anthropic's Small Business plugin. Even when Zoho Books is connected, Claude is told to ask for two things the connector cannot supply. One is the Profit and Loss export, because the connector has no report endpoint. The other is a bank statement, because there is no bank-transaction feed.

The connector does supply the register, which for Zoho Books means invoices, expenses and purchase orders, along with the uncategorised count. If Zoho Books were not connected at all, Claude would also ask Farida for the Account Transactions export.